**Which events should make my Python loop exit when streaming a Claude Managed Agents session?**

Two of them, and one has a condition. Break on `session.status_terminated`. Break on `session.status_idle` only when `event.stop_reason.type` is something other than `"requires_action"`:

```python
for event in stream:
    if event.type == "session.status_idle":
        if event.stop_reason.type != "requires_action":
            break
    elif event.type == "session.status_terminated":
        break
```

An idle status with `requires_action` means the session is waiting on your client, so the turn isn't finished and the loop has to keep streaming. Exiting at that point abandons a session that still expects something from you. The stream ending by itself isn't an exit signal either: it can fail or close early, so reconnect until you read one of these two statuses.